Two configuration lines and one sentence of instructions can define a summarizing agent on the Claude API. Put `name: Summarizer` and `model: claude-opus-5-6` in the frontmatter of a Markdown file. Under it, write "You are a helpful assistant that writes concise summaries.", which fills the agent's `system` field. Saving the file in the `agents/` directory marks it as an agent. The `ant` CLI command that reads it is `ant apply` (version 1.30.0 or later):

```bash
ant apply agents/summarizer.md
```